**Asking about the table near the end of a lease**

Suppose you want Claude to explain a fee table in a lease PDF. Open the file in a PDF viewer, note the page number that the viewer reports for the table, and cite that number in your question. Then arrange the Messages API content so the file comes ahead of the question. These two habits, logical page numbers and PDF-before-text ordering, are best practices for PDF support on the Claude API.